`inferenceStreamIdleTimeoutSec` in Claude Desktop on third-party (3P) takes an integer from 300 to 1,800, and its default is 300. The key, available since version 1.44121.1 and only for the LLM gateway provider, counts the extra seconds to wait for model output on a stream that sends only keep-alive pings. One limit applies on the Code tab: a session there ends after 16 minutes of silence, so raising the value past 900 has no further effect on that tab.